A Claude API key does not belong in application code. A key written into a file can leak, and the error associated with that mistake is a 401, type `authentication_error`, which is not retryable. The key should come from an environment variable, `ANTHROPIC_API_KEY`, set outside the program:

```bash
export ANTHROPIC_API_KEY="your-key"
```